Mechanics using a garage-management app will soon get two new tools backed by Claude. In the first, they type any request and read whatever Claude writes. In the second, they tap a button and their inspection notes become a short job summary. The developer senses that the two differ in kind and wants the right vocabulary.

Claude Platform calls the first tool a promptable offering: the developer's own customers, known as end customers, give Claude open-ended instructions and receive open-ended output. The second fits the non-promptable category, which covers offerings that reliably limit the instructions, the output, or both. Limiting one side is enough, provided the app actually enforces the limit. The label matters when the developer offers end customers Enterprise Frontier Safeguards (EFS) or, on certain models, zero data retention (ZDR).